**Security review note: the async call reference is not a credential**

*System under review:* a purchasing agent on the Claude Messages API that uses async tools. Its `request_approval` call gets a `tool_result` with `status: "running"` straight away, and the decision arrives later as a late result, a second `tool_result` for the same call.

*Proposal received:* the team noticed that Claude mentions a short label for each async call. They suggested treating any text that carries the label as a confirmed approval, and using the label as a lookup key.

*Where the label comes from.* The API adds short text of its own to running results and late results, and that text assigns each async call a brief reference. The application doesn't author or parse the added text, although it is counted as input tokens.

*Finding 1: it can't serve as a key.* The reference is meant only for Claude. It is a different value from the call's `id`, and the application isn't supposed to send or parse it.

*Finding 2: it isn't secret.* Claude's responses or thinking can contain it. Whoever can read those, including the agent's end users, can learn it.

*Finding 3: it authenticates nothing.* The presence of the reference doesn't prove that a result is real. While a call is running, text in another tool's output can imitate that call's result, and Claude sometimes accepts it. The API can't prevent this.

*Recommendation.* Reject the proposal. The purchasing function should refuse to act until the application's own records, filled by the approver itself, show the approval. It should take an ID and look up the payee or address from those records. Claude keeps working during the approval call, so it can attempt the purchase before any decision exists.